**Caching both the system prompt and the growing history**

A multi-turn chat on the Claude API resends two things on each call: a fixed system prompt and a message list that gets longer. Prompt caching can cover both with two breakpoints. You place the first yourself, where the system prompt ends. The API positions the second after the last message, provided the request includes a top-level `cache_control` of type `ephemeral`. The Python below assumes `shared` holds the other settings and `cached` is a custom helper that marks a block for caching.

```python
request = shared | {
    "system": [cached({"type": "text", "text": system})],  # explicit breakpoint
    "messages": history,
    "cache_control": {"type": "ephemeral"},  # API-placed breakpoint
}
```